**MCP tool errors that neither Claude nor the person can fix**

An MCP (Model Context Protocol) tool error that neither Claude nor the person using Claude can fix should tell Claude what to pass on to the person. A typical case is an outage in the API behind the tool. When a company's booking API is down, the `find_available_rooms` tool fails no matter what Claude changes. The error message can say: "The booking API isn't responding. Tell the staff member to try again later."